Two colleagues at a design agency test the same Claude Code plugin. One is asked to confirm the folder before anything loads, while the other never sees a question and wonders whether a safety check is broken.

Nothing is broken. `claude plugin eval` (Claude Code v2.1.269 or later), which scores a plugin against its test cases, skips the `Trust this plugin directory?` prompt in three cases:

* The directory was already trusted, either at this prompt or in an interactive `claude` session.
* The target is the name of an installed plugin or a skills-directory plugin.
* The command includes `--trust-plugin`.

The second colleague had trusted the folder in an interactive session weeks earlier, so the first case applied. The `--trust-plugin` flag comes with a limit: it is only for a plugin you would run on your own machine, not a way to hurry past the question for unfamiliar code.